Writing Claude Code managed settings for a single RBAC (role-based access control) group takes a `POST` to `/v1/organizations/claude_code/managed_settings/rbac_groups/{rbac_group_id}`, and reading them takes a `GET` to the same path. Each request yields `BetaClaudeCodeRbacGroupManagedSettings`. A Rust developer who looks for `create` or `update` will not find either here, because the Anthropic Rust SDK names the write `set(RbacGroupSetParams)`. It sits beside `retrieve(RbacGroupRetrieveParams)` on the beta resource `client.beta().organization().claude_code().managed_settings().rbac_groups()`.

```rust
// params: RbacGroupRetrieveParams
client
    .beta()
    .organization()
    .claude_code()
    .managed_settings()
    .rbac_groups()
    .retrieve(params)
    .await
```